Large-scale analyses that staff previously could not have carried out themselves were one end of the range of work that Claude had changed at the Garvan Institute of Medical Research; the most basic tasks were the other. People with existing technical skills gained efficiency too, which let them consider problems "at a higher level rather than getting down in the weeds." This account came from Professor Sarah Kummerfeld, Garvan's Chief Scientific Officer, speaking in a customer Q&A published by Anthropic.